`skill_name_taken` (409) has two fixes in the Plugins API for Claude Enterprise organizations. It is raised when a plugin in the library marketplace has a skill with the name of an organization skill, and `details.skill_name` tells you which one. On the plugin side, retry with an upload or a version that has no skill of that name. On the organization side, remove the organization skill in claude.ai.